# How to assemble a conversation for the Claude Messages API

These steps build the `messages` and `system` parameters, which the beta token counting endpoint `POST /v1/messages/count_tokens` also accepts.

**1. Put standing instructions in `system`.** A system prompt supplies Claude with context and instructions, such as a goal or a role. It goes in the top-level `system` parameter, either as a string or as an array of text blocks.

**2. List the turns.** Give each message a `role` and `content`, alternating `user` and `assistant`, since that is the pattern Claude models are trained on. Back-to-back turns from the same role get merged into one. Stay within 100,000 messages per request.

**3. Pick a content form.** A plain string is shorthand for an array holding one `"text"` block, so these two messages mean the same thing:

```json
{"role": "user", "content": "Hello, Claude"}
```

```json
{"role": "user", "content": [{"type": "text", "text": "Hello, Claude"}]}
```

In the array form, each content block declares its own `type`.

**4. Decide whether to prefill.** Prefill means making the last message an `assistant` message, so that the response picks up directly from that text and part of the answer is constrained:

```json
[
  {"role": "user", "content": "What's the Greek name for Sun? (A) Sol (B) Helios (C) Sun"},
  {"role": "assistant", "content": "The best answer is ("}
]
```

Check model support before doing this. Creating a message that ends in a partial `assistant` response returns a 400 error on models that don't support prefill.